Keeping one client's or engagement's context apart from all the others is handled in the AI Governance Legal plugin through file-management logic built around matter workspaces. A user has five actions for these workspaces: new, list, switch, close, or detach (practice-level). In this Claude marketplace plugin, the skill that provides those actions is named matter-workspace.